A Claude Tag identity token is the short-lived token Claude exchanges at a Google Cloud workload identity pool. Its issuer is `https://identity.anthropic.com/agents`. Its subject always begins with the organization's subject prefix:

```text
wimse://identity.anthropic.com/org/<your organization ID>/agent/
```

The subject ends with the ID of one agent, which is Claude's identity in one Slack channel. The organization ID found between `/org/` and `/agent/` also appears as the value of the token's `tenant` claim.